# How to connect GitHub for Claude Code cloud sessions

Claude Code cloud sessions run on cloud infrastructure, so they need access to your GitHub repositories before they can clone code or push branches. You can grant it in one of two ways.

## Option 1: Authorize the Claude GitHub App

1. Begin web onboarding for Claude Code on the web.
2. Authorize the Claude GitHub App.
3. Make sure the app is installed on each private repository that sessions should work in.

Sessions can then reach any public repository, along with the private repositories where the app is installed. Choose this route for browser onboarding, or if your team wants Auto-fix for pull requests.

## Option 2: Run `/web-setup`

In your terminal, run:

```
/web-setup
```

The command sends the token from your local `gh` CLI (the GitHub command-line tool) to your Claude account. Sessions can then reach every repository that token can access, with or without the Claude GitHub App installed. This suits individual developers who already use `gh`.

Some members can't use it. Organizations with Zero Data Retention enabled or with the HIPAA configuration applied don't have `/web-setup`. On Team and Enterprise plans, the command is hidden until an Owner turns on the **Quick setup** organization setting, which is off by default.

## Where the credential is kept

In Anthropic-hosted environments, your GitHub credentials are stored encrypted on Anthropic's servers and are never placed in the session's VM. When the VM performs a GitHub operation, the request passes through the GitHub proxy, and the proxy adds the credential on the server side.